**Our SIEM connector reads the Compliance API Activity Feed in `created_at` windows that never overlap. It seems to have skipped a `cmek_preserve` event. How?**

The event likely became visible after your connector had moved past its window. Most activities follow the feed's usual 1-minute indexing lag, but the two Access Transparency types, `anthropic_access` (a human view by Anthropic personnel) and `cmek_preserve` (content preservation), do not. Either can surface up to 2 business days after its `created_at`. For these two types, make consecutive windows overlap by at least 2 business days: set each poll's `created_at.gte` at least that far before the previous poll's `created_at.lt`. A smaller overlap can still drop a late-indexed event. Overlapping windows return some activities more than once, and each activity's unique `id` lets you recognize the repeats.